Repeated connection errors on the very first prompt are a known symptom when the Claude Code CLI is set up for Microsoft Foundry. The first prompt is the moment Claude Code connects to the Azure resource. The thing to check is whether the configured resource name is real or is still placeholder text, because a wrong name produces an endpoint URL for a nonexistent host. That name lives in the environment variable `ANTHROPIC_FOUNDRY_RESOURCE`, which should contain the actual name of the Foundry resource.